A genealogy app feeds Claude transcribed letters and census pages over a long session. To judge how much room is left, the developer adds up the tokens of the uploads and of the replies shown on screen. The reported usage is higher than the visible text explains.

The missing part is thinking, the reasoning that Claude does before it answers. On the Claude API, thinking counts against the model's context window, the token capacity available to the conversation. A response shows only a summary of the thinking or nothing, while output tokens count all of it.

To measure it, read this field on each response:

```text
usage.output_tokens_details.thinking_tokens
```

It gives the share of output tokens that went to thinking, and the app's estimate should include it. Which earlier thinking blocks are kept differs by model, so the budget needs checking for each model.